**Exercises with solutions: Go, Rust and the API version on `bedrock-runtime`**

All four exercises concern Claude on Amazon Bedrock's `bedrock-runtime` endpoint. Recall that the latest Anthropic SDK defaults to API version `2026-10-21`, that Claude models numbered 4.6 or lower don't support this version on Bedrock, and that sending it to them can return a 400 error.

**Exercise 1.** Write the command that adds the Bedrock package of Anthropic's SDK to a Go module.

*Solution.*

```bash
go get github.com/anthropics/anthropic-sdk-go/bedrock
```

**Exercise 2.** A Rust developer ran `cargo add anthropic` and nothing else. Give the complete Bedrock setup.

*Solution.* The `bedrock` feature is missing, and so is `tokio` with its `macros` and `rt-multi-thread` features:

```bash
cargo add anthropic --features bedrock
cargo add tokio --features macros,rt-multi-thread
```

**Exercise 3.** That Rust program must call Claude Opus 4.6. A colleague proposes pinning a crate release from before `2026-10-21`. Evaluate the proposal.

*Solution.* It can't be carried out, since the Rust SDK has no version older than that API version. The fix is to give the client's `anthropic-version` header the value `bedrock-2023-05-31`, which is how Rust reaches any model numbered 4.6 or lower on Bedrock.

**Exercise 4.** A separate program calls `InvokeModel` with an AWS SDK such as Boto3, without any Anthropic SDK. Where does its API version come from, and does the new default change it?

*Solution.* The developer sets it in the request body, in a field called `anthropic_version`. The Anthropic SDK's default doesn't apply to such a request. Note the two spellings: the hyphenated `anthropic-version` is the client header in Exercise 3, and the underscored `anthropic_version` is the body field here.